**Writing a profile that leaves refreshing to the back end**

In a Linked billing agent sandbox (Claude Platform OAuth, in beta), the SDK should use the customer's access token and never attempt a refresh. Omitting `client_id` from the profile achieves that, since adding it makes the SDK look for a refresh token in the file and renew the token on its own. What remains in `configs/customer.json` is a version and an authentication block:

```json
{"version": "1.0", "authentication": {"type": "user_oauth"}}
```

The authentication type declared there is `user_oauth`.